**My MCP server has tools, and I'd love to ship a "how to use these" playbook with it. Does MCP have a standard way to do that?**

It does: the Skills Extension, described in SEP-2640 (created 2026-04-23). This Model Context Protocol (MCP) extension sets a convention for serving Agent Skills from a server, and it builds on the Resources primitive that MCP already has. Your playbook becomes a skill, which is a directory of files that gives an agent structured workflow instructions. The smallest possible skill is a directory holding only a `SKILL.md` file. SEP-2640 is Final and records the design as accepted, so confirm the exact requirements in the current MCP specification and its changelog before implementing.